In Anthropic's legal plugin, the `/review-contract` skill tells Claude what to examine in an indemnification clause. Claude looks at whether the indemnity is mutual or unilateral and what triggers it: IP infringement, data breach, bodily injury, or breach of reps and warranties. It checks whether the obligation is capped, which is often under the overall liability cap and sometimes not at all. Procedure matters too, meaning notice requirements, the right to control the defense and the right to settle. Finally, Claude considers whether the indemnitee must mitigate and how the clause relates to limitation of liability.